Gustavo owns an online tea shop and gets a report with few complaints. He asks whether things are fine or whether some account simply wasn't read. The review-reputation skill in Anthropic's Small Business plugin tells Claude to end every run with a Sources block of counts and named failures, listing the connector actually read on each line. Its example is a Stripe and Zoho Desk shop:

```
Sources pulled — Apr 28 to Jul 27

  Google reviews (export)      14
  Yelp (web, partial)           6   — page shows most recent only
  Stripe disputes               3
  Stripe refunds                7
  HubSpot tickets               0
  Zoho Desk tickets            12   — 2 open, priority High
  Gmail threads                11
  Shopify orders              182
```

A PayPal and HubSpot shop lists those instead. The notes after the dash matter because a missing source looks exactly like one with nothing bad in it unless it is named.